**Q: New to the Claude iPhone app. When it wants my calendar or location, what will I be asked, and can I say yes just one time?**

Yes, a one-time approval is available. For features that require permissions, such as location or calendar access, Claude for iOS requests permission contextually, with a clear explanation of why the access is needed. You are then prompted to approve the action with one of three options: **Allow once**, **Always allow**, or **Don't allow**. If you ask "When am I free this week for a 30-minute meeting?" and haven't granted calendar access yet, the request appears at that point. The location tool is currently unavailable to members of Team and Enterprise plans.